Release verification is the opening step in running the Claude Enterprise MCP tunnel stack from a private registry. You perform it at the public addresses, before anything is copied. The copy follows, and it has two requirements: copy by digest, and use a tool that keeps the digest. `crane copy` is a tool of that kind. When the release is in your registry, point your Helm or Docker Compose deployment at the copies.